Neither Bedrock listing, Claude Platform on AWS, the Google Cloud offerings nor Microsoft Foundry names Claude Mythos Preview among the models for compaction (beta summarizing of older context). A single platform does, for Messages API requests and Managed Agents sessions alike, and it also covers Mythos 5, 5.1 and 5.2. That platform, with the broadest compaction lineup, is the Claude API.